**New options added at the top of the payload**

By habit, the maintainer of an insurance-claims summarizer puts each new option first in the request body. The app calls `claude-opus-5` over raw HTTP on Claude Models on Google Cloud (Google managed), uses prompt caching for a long policy handbook, and now needs cut-off summaries to continue.

Resumable Messages (beta, header `resumption-2026-10-08`) handles that with a resumption token that a follow-up request sends back. The habit has to change, though. When prompt caching is used on this platform, `messages` must come before `resumption` in every request body:

```text
messages
resumption
```

Any other top-level field that changes during the turn also belongs after `messages`. If the maintainer later moves to the Python, Go, Java, or PHP SDK, the rule is different: leave field order alone and keep `max_tokens` the same for the whole turn.